# Troubleshooting: CMEK verification fails, or logs look wrong

These entries cover customer-managed encryption keys (CMEK), where a key in your own key management service (KMS) protects data stored at Anthropic.

## Clicking Verify rejects the key

Check whether the key carries your Anthropic organization ID. Anthropic tests for it when you click **Verify**, or **Add** on Claude Enterprise, and a key that lacks it fails. Your KMS determines whether the ID belongs in a key policy condition, a label, or a tag.

If the key already serves another organization on Claude Platform or Claude Enterprise, the first organization's ID is not enough. A shared key needs the ID of every organization that uses it.

Claude Platform on AWS works differently. There the key policy names your AWS account in place of the organization ID.

## The cloud audit log shows no key activity

Your cloud's audit log is able to record each operation Anthropic performs with the key, but the logging is not always on already. Where it must be enabled, the setup page for your KMS lists that step as a prerequisite.

## AWS CloudTrail contains errors

Some CloudTrail entries are expected errors, so an error entry alone does not prove that the setup is broken.

## Key operations are missing from the Compliance API Activity Feed

They are absent by design. The Activity Feed reports changes to your CMEK configuration and leaves key operations out. Look for those in your cloud's audit log.